`medium` effort came out well on research and knowledge tasks in Anthropic's published runs. Effort, set through `output_config.effort` on Claude API models that support it, scales how deeply the model thinks and calls tools. At `medium`, accuracy equaled that of `high` at noticeably lower cost, and `high` added nothing measurable. Going down to `low` removed a third to a half of the cost per task and gave up a few points of accuracy. Figures shift by model and workload, so treat them as a rough guide.